**Q: I sent a huge screenshot through the Claude API, asked for pixel coordinates, and they land in the wrong spot on my file. I thought coordinates always referred to the file I uploaded?**

They refer to the image Claude saw, after any automatic server-side downscaling. An image over the model's limits (2576 pixels and 4784 visual tokens on high-resolution-tier models such as claude-fable-5 and claude-sonnet-5, 1568 for both on the standard tier) is shrunk first. The Claude Cookbook's Python zoom tool performs the same resize client-side with Pillow before uploading, so coordinates map 1:1 onto the image you hold. Its `resized_size()` helper computes the size Claude resizes to, and an image already at that size passes through untouched:

```python
def prepare_image(image: PILImage.Image) -> PILImage.Image:
    target = resized_size(image.width, image.height)
    if (image.width, image.height) == target:
        return image
    return image.resize(target, PILImage.Resampling.LANCZOS)
```